**Delegated work inherits the session's settings in Claude Code**

Better output quality on delegated tasks was the stated benefit when Claude Code 2.1.198 let subagents and context compaction inherit the extended thinking configuration of the session. Model choice began to carry over too for one built-in agent, which now uses whatever model the main session uses, with opus as the ceiling, rather than haiku. That agent is Explore.